**`phone:read:list_call_logs` and `phone:read:call_log` on the Zoom Phone Dashboard**

`phone:read:list_call_logs` is the granular OAuth scope for two Zoom Phone Dashboard endpoints, "List past call metrics" and "List call logs", according to the granular scopes reference in the partner-built Zoom plugin of anthropics/knowledge-work-plugins. The singular `phone:read:call_log` serves a third Dashboard endpoint, "Get call details from call log". Each scope has two variants:

```
phone:read:list_call_logs:admin
phone:read:list_call_logs:master
phone:read:call_log:admin
phone:read:call_log:master
```